Safari has its own row in the troubleshooting table of the HD video resolution guide in the Zoom plugin for Claude. When HD video from a Zoom web SDK doesn't work in Safari, the guide gives the cause as SharedArrayBuffer (SAB) not being supported. The solution it offers is to check that the Safari version is 15.2 or later.